# How to take a review reply from draft to post in the Small Business plugin

Anthropic's Small Business plugin, published in the GitHub repository anthropics/knowledge-work-plugins, includes a skill called review-reputation. Its reference file `response-patterns.md` instructs Claude on how to prepare public replies to customer reviews on an owner's behalf. These are the steps it sets.

1. **Look for a reply that already exists.** Before any drafting begins, Claude is to check whether the owner has responded. A review the owner has already answered gets no further response.

2. **Read the voice profile.** The file to open is `../../../shared/voice-profile.md`, the plugin's shared voice profile. Replies carry the owner's name, appear in public and stay there permanently. For that reason the skill calls a guessed voice "worse here than anywhere else in the plugin."

3. **Write fewer than 60 words.** Length itself sends a message: a long reply comes across as arguing, no matter what it contains.

4. **Show the draft beside the review.** The owner should judge the two together. The skill's template lists the star rating, platform, date, reviewer and review text, then the draft reply, and closes with the question "Post this, edit it, or skip it?"

5. **Collect approvals singly.** Each reply is approved by itself. In the skill's words, "A batch approval on eight public responses is how a wrong one goes live."

6. **Post only after the owner has read it.** Every response starts as a draft awaiting approval, because a public response cannot be taken back once it is up.